# Review comments on a draft runbook for risk detection

A platform team drafted a runbook for risk detection on its self-hosted Claude Managed Agents server. Risk detection has Claude review agent sessions daily, using calls to Claude Haiku 5.5, and it emails the team when a daily check finds new high-risk sessions. The reviewer quoted three lines and commented on each.

**Draft line 1:** "An empty inbox means that the agents behaved."

*Comment:* Please rewrite this. An inbox can also be empty because a check didn't run or because an email didn't arrive. *Risk detection troubleshooting* has fixes for both failures, so link it here: https://platform.claude.com/docs/en/managed-agents/self-hosted/risk-detection/troubleshooting. Add that alerts depend on a mail server, which is connected once. Even a completed check is not proof, because the Claude Haiku 5.5 review can miss risky behavior, and checks skip very large sessions.

**Draft line 2:** "We host the server, so session content stays with us."

*Comment:* That is wrong once risk detection is on. A check sends each reviewed session's content to our inference provider, including any credential in a tool result. Point readers to *Data and access in self-hosted Claude Managed Agents*, which lays out what leaves the network and who can reach the server: https://platform.claude.com/docs/en/managed-agents/self-hosted-data-and-access.

**Draft line 3:** "Deleting a session removes everything about it."

*Comment:* Risk detection reviews live in our database and remain there after the session is deleted. State that directly, and send readers to the risk detection data handling details for more.